**Confirming a change by running the app in Claude Code**

Tests and type checks are one kind of evidence about a code change; watching the real app behave correctly is another. Claude Code has a skill that takes the second route: it builds the project's app, starts it and looks at what happens, in order to check that the change works as intended. That skill is invoked as `/verify`.